**Q: Who controls my Claude for Education account, me or the school?**

The school manages it, through a specific role. Your university's organization designates a Primary Owner, and that Primary Owner manages your Claude for Education account together with all of the data associated with it. Claude for Education is Anthropic's commercial offering tied to a university partnership, so the account sits inside your university's organization. Managing the data does not mean that every data tool is switched on, though. Primary Owner Data Exports, Audit Log, and Thumbs Feedback all start out disabled on Claude for Education, and the Primary Owner has to go through Anthropic support to request and enable access.